Every refusal from `claude-opus-5-5` in this Python SDK code leads to a retry on `claude-opus-4-8` with the token, but only some retries carry the partial answer along.

```python
def continuation(content):
    blocks = [block for block in content if block.type != "tool_use"]
    if blocks and blocks[-1].type == "text":
        blocks[-1] = blocks[-1].model_copy(update={"text": blocks[-1].text.rstrip()})
    return {"role": "assistant", "content": blocks}

details = response.stop_details
if details and details.type == "refusal":
    token = details.fallback_credit_token
    if details.fallback_has_prefill_claim:
        messages = [*messages, continuation(response.content)]
    response = client.beta.messages.create(
        model="claude-opus-4-8",
        max_tokens=1024,
        cache_control={"type": "ephemeral"},
        messages=messages,
        fallback_credit_token=token or anthropic.omit,
        betas=["fallback-credit-2026-07-01"],
    )
```

Here `response` starts as the first reply, requested with the same beta. The extra assistant message is added only when `fallback_has_prefill_claim` is true, under the Claude Messages API's fallback credit beta.